A designer-developer making a font preview app wants an agent to run scripts on her MacBook. She copied a teammate's Linux setup commands, and `mkdir` fails when it tries to create `/workspace`.

The failure comes from macOS, where the root volume is read-only. For self-hosted sandboxes in Claude Managed Agents (beta), the `ant` CLI worker, the process that executes the agent's tool calls on your host, should be given a directory inside your home directory on a Mac:

```bash
mkdir -p ~/workspace
ant beta:worker poll --workdir ~/workspace
```

`ANTHROPIC_ENVIRONMENT_KEY` and `ANTHROPIC_ENVIRONMENT_ID` need to be exported beforehand, since the worker reads them.

One more step applies if the agent uses skills: add the directory's full path to the agent's system prompt. Running `echo ~/workspace` prints that path. Her agent has a skill for font checks, so she pastes the printed path into its system prompt.